**Claude Sonnet 5.5 and the model check on replayed reasoning**

Claude Sonnet 5.5 passes the model check, the API's test of whether the current model reads blocks from the model that produced them, for `thinking` blocks from Claude Sonnet 5, Claude Opus 4.8, Claude Haiku 4.5 and earlier models, plus Claude Haiku 5.5. Blocks from Claude Opus 5, Claude Opus 5.5 and all Claude Fable and Claude Mythos models fail it. Moving onto Claude Sonnet 5.5 from an Opus 5-series, Fable or Mythos model produces `model_binding_mismatch` drops, with a 200 under both `"error"` and `"drop_block"` values of `prefix_mismatch_behavior`.